Priya looks after a build agent and wants to stop it from writing to any of her company's upload hosts, whose names all end in the same suffix. The network request-rule lists of Anthropic's Sandbox Runtime (srt), such as `allowRead`, `allowWrite` and `denyWrite`, can express this. Each entry is a host written as in `allowedDomains`, then an optional path using the filesystem's globs.

```json
{
  "network": {
    "allowedDomains": [],
    "deniedDomains": [],
    "tlsTerminate": {},
    "denyWrite": ["*-upload.example.com", "git.example.com/admin"]
  }
}
```

In the ask and deny lists a host takes `*` anywhere, as in `*-upload.example.com`, and a `*` in the path also matches `/`, because a segment can hold `%2F`. srt matches the path decoded, in any letter case and without the query. An entry covers what is under it, so `git.example.com/admin` covers deeper paths. The exception is a glob in an allow list or in `unless`, which matches exactly.